A clinical operations manager planning staff and budgets needs the basic shape of a trial in one spot: how many groups, how many hospitals, how many patients, and for how long. In protocols drafted with Anthropic's clinical-trial-protocol skill (anthropics/healthcare repository), that is subsection 4.1, Overall Design. The skill has Claude state:

- the phase: Phase 2 or 3 for drugs, Pivotal for devices, or N/A
- randomized vs single-arm, and controlled vs uncontrolled
- blinding (open-label, single-blind, double-blind or triple-blind) and who is blinded
- the allocation ratio, such as 1:1, and stratification factors if applicable
- each study arm's intervention, dose and duration
- single-center vs multi-center, the approximate number of sites and their geographic distribution
- the enrollment, treatment and follow-up periods and total duration
- the sample size per arm and in total

The study type is given as an interventional clinical trial.